**`CronCreate`, `CronList` and `CronDelete`**

These are the tools Claude uses for session-scoped scheduled tasks in Claude Code.

| Tool | What it does |
| :- | :- |
| `CronCreate` | Schedules a new task from a 5-field cron expression, the prompt to run, and whether it recurs or fires once |
| `CronList` | Lists tasks with IDs, schedules, next run times and prompts |
| `CronDelete` | Cancels a task by ID |

Next run times in the terminal rows under `CronCreate` and `CronList` calls require Claude Code v2.1.299 or later.